`ZoomCCInterface` is the starting point for channel initialization in the Zoom Contact Center Android SDK, as the lifecycle guide in the partner-built Zoom plugin for Claude describes it. The app first gets the service from `ZoomCCInterface`. Second, it builds a `ZoomCCItem`, the object that carries settings such as `sdkType` and `serverType`. Third, it passes that item to the service. Fourth, it adds one or more listeners. The third step is written as:

```
service.init(item)
```